**We call Claude through a cloud provider and may switch providers later. Where can we rely on unbuffered streaming of tool arguments?**

The feature you're describing is fine-grained tool streaming, enabled by setting `eager_input_streaming` to `true` on a user-defined tool in a streaming request. Its status is stable on each of these platforms:

- Claude API
- Amazon Bedrock, including bedrock-runtime
- Claude Platform on AWS
- Claude Models on Google Cloud, both Anthropic managed and Google managed
- Microsoft Foundry

Wherever you run it, tool input is streamed without buffering or JSON validation, so accumulate the fragments and guard the parse against partial or invalid JSON.